The events team at a museum connects its agent to a calendar server over MCP. Sofia, who administers the agent, wants lookups to run freely, new bookings to wait for a person's approval, and deletion to be unavailable.

Claude Managed Agents (beta, header `managed-agents-2026-04-01`) expresses this in the `mcp_toolset` entry of `tools` on `POST /v1/agents`. The optional `default_config` covers all tools from that server, with `enabled` (true if not specified) and `permission_policy`. The optional `configs` array holds per-tool overrides. Each gives the MCP tool's `name`, 1 to 128 characters, and its `enabled` or `permission_policy` value overrides `default_config`:

```json
{
  "type": "mcp_toolset",
  "mcp_server_name": "calendar",
  "default_config": {"permission_policy": {"type": "always_allow"}},
  "configs": [
    {"name": "create_event", "permission_policy": {"type": "always_ask"}},
    {"name": "delete_event", "enabled": false}
  ]
}
```

Here `always_allow` approves calls automatically and `always_ask` requires user confirmation before execution. The name `calendar` must match a server in the agent's `mcp_servers` array.